**A colleague told me the Claude Compliance API's security posture call only says which security controls an organization has, not how they're doing. True?**

That is mistaken. The security posture endpoint of the Claude Compliance API gets an organization's security controls and also their current results. The request is:

```
GET /v1/compliance/organizations/{organization_id}/security_posture
```

Its operation name is "Get an organization's security posture", where the posture means those controls together with the current result for them. Supply the organization in the `{organization_id}` path parameter, and write the last segment with an underscore, as `security_posture`. It is distinct from `GET /v1/compliance/organizations/{organization_id}/settings`, which retrieves the organization's effective settings.